Model cards is the title of an index page in the Claude Platform documentation, found at https://platform.claude.com/docs/en/resources/overview. It gathers links to the system cards and model cards for Claude models, which are documents that give detailed documentation of a model or a group of models. Its entries reach back to the Claude 2 Model Card and forward to the Claude Opus 5.6 and Sonnet 5.6 System Card.